Overnight staff at a greenhouse grower check climate readings through Claude, and the connection runs on one machine with Docker Compose. A sister site runs it on Kubernetes. Both are due for an update, and the one-machine site can't go dark.

When an MCP tunnel upgrade in Claude Enterprise reaches the step that applies the change, there are two procedures. To keep a single Docker Compose host serving, the grower uses the procedure for applying the change with no gap. Otherwise, the regular procedure for applying a change is the one to follow, which covers the sister site.

On Kubernetes there is also bookkeeping: the team uses the new release's chart version and digest and writes both down, because later changes to the install need them. Each site finishes by testing its tunnel with a tool call.